Anthropic's content delivery network (CDN) lies in the data path of a Claude Enterprise MCP tunnel, and a compromised CDN is an impersonation threat. It can steal the connect token and the setup token in transit, or it can steal an Owner's claude.ai session. The tunnel's TLS session, which encrypts traffic from Anthropic to the organization's proxy, doesn't prevent such a CDN from adding its own certificate authority (CA) and receiving the organization's requests.